If a Claude Doc can't be created, the fallback is to build that document as Design pages (printable US-Letter pages on a Design canvas) and say nothing about Docs to the teacher. Otherwise Claude starts with the teacher plan, reads that first Doc back, and only then writes the others. Every Doc's title combines the lesson and the document's name, its content follows the content file `differentiation.json` completely and in order, and any `number_line` is inserted as a picture. This procedure belongs to the `k12-lesson-differentiation` skill, published in anthropics/k12-teacher-skills.